A front-end developer's chat window prints `[object Object]` where the customer's words should appear. He assumed each incoming message held its text as one plain string.

His app reads a Claude Managed Agents session (beta) through the event stream at `GET /v1/sessions/{session_id}/events/stream`. In the documented example, a `user.message` event, which represents a user message in the session conversation, keeps its words in an array of blocks:

```json
{
  "id": "sevt_011CZkZGPp1iBcp4kaQSihUm",
  "content": [{"text": "Where is my order #1234?", "type": "text"}],
  "type": "user.message",
  "processed_at": "2026-03-15T10:00:00Z"
}
```

That example has four fields. The `id` begins with `sevt_`, `type` is `"user.message"`, `content` is an array of blocks such as `{"type": "text", "text": "..."}`, and `processed_at` is a timestamp. The fix is to loop over `content` and render the `text` value of each text block.